Two colleagues in a human resources team have opposite complaints about AI. One pastes everything into a chat window and sees no big change in her workload. The other hands off tiny questions as if they were full jobs and grows impatient waiting. Austin Lau of Anthropic describes both habits in his June 3, 2026 article on Claude Cowork. The most common mistake, according to him, is reaching for chat for everything and never feeling the difference Claude Cowork can make. The opposite mistake is giving Claude Cowork one-off questions and then waiting around for something chat would have answered in five seconds. His rule of thumb addresses both: chat for whatever fits in a few exchanges, and Claude Cowork for deliverables and multi-step tasks.